**Knowing the format before knowing the words**

Father Okoye needs slides for a parish council meeting. He has no earlier chat with Claude on the topic, and the last time he described a task loosely he received a document when he had pictured a presentation. This time he would like to settle the format first.

The Artifacts page in Claude's sidebar lets him do that. Artifacts are the docs, decks, designs and other work Claude builds beside a conversation, each with its own page. Besides holding everything he has made, the Artifacts page can start a new one: under Make something new, he picks the kind he wants.

Claude Slides, Docs and Design are available on every plan, including Free, so a deck is open to him. If Claude ever makes the wrong kind in a chat, saying "make this a Claude Slides deck" corrects it.